Figma design systems often include writing guidelines alongside visual specs, according to the discover-brand skill of Tribe AI's Brand Voice plugin for Claude Cowork. For that reason the skill checks file descriptions and comments for brand context and looks for "voice and tone" sections in design system documentation. It also holds that brand personality descriptions in design files reveal voice attributes.